Diego wants his terminal to beep when Claude Code needs him. His script writes a bell character straight to `/dev/tty`. It works when he runs it himself and fails when Claude Code runs it. His Windows teammate has no such device at all.

The script is a Claude Code hook, and hooks run without a controlling terminal, so writing escape sequences directly to `/dev/tty` fails. The fix is the `terminalSequence` field of the hook's JSON output. The hook returns the sequence, whether a desktop notification, window title or bell, and Claude Code emits it through its own terminal write path. This is race-free and works on Windows.

```bash
seq=$(printf '\007')
jq -nc --arg seq "$seq" '{terminalSequence: $seq}'
```

The field works only in an interactive session while the interface is open, and only with `async` and `asyncRewake` left off.